`revoked_connection_ids` can mislead after a failed unlink in Linked billing (Claude Platform OAuth, beta). If the Claude API unlink endpoint, `POST /v1/user_profiles/{id}/unlink`, returned `503` and you repeat the call after a day has passed, the response can be a `200` with that list empty. The late repeat doesn't revoke what remains of the connections that the failed request ended, and those can keep OAuth tokens or billing access. To finish, send an `auth.claude.com` revocation request for each `connection_id` stored before the failure.